**Q: I keep seeing DeepsearchQA cited in Anthropic's web search results. It's another find-the-one-hidden-answer test, right?**

A: It isn't; that description fits BrowseComp. DeepsearchQA gives agents research queries that have many correct answers, and all of them must be found via web search. The benchmark checks whether an agent can systematically plan and carry out multi-step searches without missing any answers. Results are reported as an F1 score, which balances precision and recall, so it captures both how accurate the returned answers are and how complete the search was. Anthropic used DeepsearchQA in February 2026 to evaluate dynamic filtering, the code-based filtering of search results in Claude's web search and web fetch tools.